A machine learning engineer is mapping the smaller files of the merchant agent in Anthropic's repository anthropics/commerce-agents for a team handbook. Three of them puzzle him: one seems to detect when staff ask for an edit, one names a boundary around store data, and one relates to what the agent remembers.

In the `merchant_agent` package, `grounding.py` holds the metrics and queue grounding rules and the `change_requested` detector, and these are for the earlier models. The grounding lexicons are configured separately, in `MerchantAgentConfig`. The other two files, `fencing.py` and `memory.py`, hold the `merchant_data` fence and the extraction prompt. His handbook entry should keep the qualifier on `grounding.py`, since its rules and detector are marked as being for the earlier models.